Owners should not be sent to the Connectors tab for a tool that already works. For that reason Anthropic's small-business plugin counts a connector as connected whenever the owner's own account entry is live, whatever the state of the plugin's duplicate registration. The ordinary "connect it" path applies only where the plugin's unauthorized copy is the sole entry; the skill then mentions, one time, two equally ranked choices: adding the connector to the account directly or authorizing the copy from the plugin's Connectors tab. These rules sit in `shared/connector-neutrality.md`.